# Claude Sonnet 5.6 model IDs across platforms

A model ID is the string that tells a platform which model should answer a request. For Claude Sonnet 5.6, five of the six platforms use the same string, and Amazon Bedrock uses its own.

| Platform | ID |
| --- | --- |
| Claude API | `claude-sonnet-5-6` |
| Claude Platform on AWS | `claude-sonnet-5-6` |
| Claude Models on Google Cloud (Anthropic managed) | `claude-sonnet-5-6` |
| Claude Models on Google Cloud (Google managed) | `claude-sonnet-5-6` |
| Microsoft Foundry | `claude-sonnet-5-6` |
| Amazon Bedrock (`bedrock-runtime`) | `global.anthropic.claude-sonnet-5-6` |

The ID is fixed. It carries no date suffix of the kind seen in Claude Sonnet 4's `claude-sonnet-4-20250514`, and no separate alias exists for it.

Two AWS offerings appear in the table with different IDs. Claude Platform on AWS takes the short form. Amazon Bedrock takes the prefixed form, which is meant for the `bedrock-runtime` endpoint, meaning the `InvokeModel` and `Converse` APIs.

Microsoft Foundry shares the short ID but adds a deployment step. Deploy the model with **Custom settings** and select a hosting option, the setting that decides where prompts are processed. **Hosted on Azure** is the default; it lacks support for some features, and some Azure subscriptions can't use it.

The software around the ID needs attention as well. The SDK constant for Claude Sonnet 5.6 comes with the latest version of your SDK, so update to get it. Any framework or gateway that adjusts requests according to the model ID should be on a release that recognizes the new one. An older release might send settings that Claude Sonnet 5.6 rejects.